`anthropic-version` cannot be skipped when calling the Security posture endpoint of Claude Platform's Compliance API: a request that lacks the header gets a 400 response. Anthropic's cURL example for this endpoint sets it to `2026-10-21`, alongside the Compliance Access Key:

```bash
curl --fail-with-body -sS \
  "https://api.anthropic.com/v1/compliance/organizations/91012d09-e48b-438e-a489-1bebfd8fa6f9/security_posture" \
  -H "x-api-key: $ANTHROPIC_COMPLIANCE_ACCESS_KEY" \
  -H "anthropic-version: 2026-10-21"
```